**Q: Our admin added an `sshHostCommands` entry called `Dev box`, but I can't find it in Claude Desktop. Where is it supposed to be?**

Open the environment selector and look under **SSH** or **Other machines**. An entry named `Dev box` appears as **Create Dev box**. Selecting it runs your organization's command to create a remote machine, saves an SSH connection, and connects.

If the item is missing, check two conditions. It doesn't appear while local sessions are turned off, which an administrator does with the `disableDesktopLocalSessions` managed settings key. It also needs the version and account that the settings reference lists for `sshHostCommands`.

Claude Desktop doesn't stop or delete a machine that you create this way, so it can keep costing money until someone deletes it with your organization's tool.